Decrypting and loading happen in a single pipeline when a self-hosted Claude Managed Agents backup is tested on Kubernetes. First pick a `pg_restore` whose major version equals your database server's, then swap the two file names below for the real paths of your backup key and backup. The connection string targets the test database, `<database>_restored`.

```bash
age -d -i cma-backup.agekey cma_server-<old-version>.dump.age \
 | PGSSLMODE=require pg_restore -d '<connection-string-for-restored-database>' --no-owner --exit-on-error
```

The left side is `age`, and the right side is `pg_restore` running with `PGSSLMODE=require`.